Kristy Crabtree, global lead of technology for programs at the International Rescue Committee (IRC), told Anthropic why frontline health data felt like the right problem for AI. The data is unique to each facility and could change at any moment, and she said close to 23,000 healthcare facilities in sub-Saharan Africa have the same problem. In her words: "We want to take action based on data, but the scale of the data problem made that insurmountable until AI was an opportunity."